Every morning, an account executive at a logistics software firm spends the time before his first call opening tabs and collecting what he needs to know. He wonders whether that gathering could be finished by the time he sits down.

Members of Anthropic's sales team handle this with a Claude Cowork workflow that they show in the on-demand webinar "How Anthropic's sales team run their week with Cowork." The workflow is a daily briefing, also called a daily prep stack. It assembles the seller's data before the first meeting of the day. Travis Bryant and Brittney Tong present it as one of the workflows they use every week, and the webinar also covers the connectors, context, and skills that let Claude know a team's pipeline and accounts.